`client.beta.messages.create` is the Anthropic Python SDK method that sends every request in the traditional tool calling loop of the Claude Cookbook's programmatic tool calling tutorial (November 24, 2025). The call passes five arguments: the model, a `max_tokens` value of 4000, the tool definitions in `tools`, the conversation so far in `messages`, and a list with one beta name. The constant `MODEL` is set to `claude-sonnet-4-6`.

```python
MODEL = "claude-sonnet-4-6"

response = client.beta.messages.create(
    model=MODEL,
    max_tokens=4000,
    tools=tools,
    messages=messages,
    betas=["advanced-tool-use-2025-11-20"],
)
```